**The `schedule` field of a Managed Agents deployment**

`schedule` is the optional part of a Claude Managed Agents (beta) deployment that sets when the configured agent instance runs. It can be a cron schedule with an expression and a time zone. This one means every weekday morning:

```json
{"type": "cron", "expression": "0 9 * * 1-5", "timezone": "America/Los_Angeles"}
```

In a returned deployment object, the schedule also reports `last_run_at` and `upcoming_runs_at`, an array of timestamps.